When a research question concerns U.S. federal or state law in a particular jurisdiction, and the answer needs citations that link through to Westlaw and Practical Law, a CoCounsel Legal subscriber working in Claude can get a fully cited report from the CoCounsel Legal plugin. A question about the law of another country falls outside what that plugin is meant to handle.